The HIPAA entry in the data handling terms for Claude Managed Agents reads "Not eligible", and it applies to all Managed Agents sub-features. Outcomes are one such sub-feature: they tell a session what the end result should look like and have a grader measure it against a rubric. Because the status covers every sub-feature, outcomes are not eligible for HIPAA. Managed Agents and outcomes are both in beta on Claude Platform.